Acceptance by an authorized legal representative is the last action when an organization enables HIPAA readiness for the Claude API in the Claude Console, and the controls may need up to an hour afterward to apply. The result is permanent. Before that point, two documents must be downloaded, and each step becomes available only after the previous download: the HIPAA Implementation Guide is one, and the other is the Business Associate Agreement (BAA), whose exact downloaded version the enablement is bound to.